**Does the Helix GenoSphere plugin return individual patient records?**

No. According to its Claude marketplace listing, every response from the Helix GenoSphere plugin is aggregated and statistically de-identified, so you receive summary results such as counts and not records for single participants. The listing adds a further safeguard: small groups are suppressed to protect participant privacy. A query that matches only a small group of people in the Helix GenoSphere™ dataset is therefore subject to that suppression. The listing applies these protections to all responses, which covers the gene-level carrier counts as well as the patient counts for medical concepts.